**`api_error`, `overloaded_error` and other batch error types**

`api_error` and `overloaded_error` are error types on an `errored` result in a Message Batch, a group of requests sent to the Claude API together. Both mean that the problem was on Anthropic's side, so the request can go out again unchanged in a new batch. `invalid_request_error` means the request needs fixing first. For any other type, such as `not_found_error` or `billing_error`, look up what the error means, then check the request and your account settings before resending.